`ContentBlockParam.ofText()` is an example of how a union is created in the Anthropic Java SDK for the Claude API. `ContentBlockParam` is a union class, and calling one of its static methods is the way to obtain an instance. Most request and response classes in the SDK have a builder plus a `toBuilder()` method for modified copies, but unions have neither of the two, which leaves the static methods as the entry point.